`limit` is an optional numeric query parameter of the Claude API's List RBAC Group Members endpoint. It controls how many items come back on each page of results. The default is `20`, the minimum is `1` and the maximum is `1000`. This request asks for 100 members per page:

```
GET /v1/organizations/rbac_groups/{rbac_group_id}/members?limit=100
```

As with the rest of the RBAC Groups API, only Claude Enterprise organizations can call the endpoint.